Claude Code contribution metrics, a public beta on Claude for Teams and Claude for Enterprise plans that reports PRs and lines of code shipped with Claude Code assistance, cover repositories hosted on github.com. For repositories on GitHub Enterprise Server, the analytics dashboard shows usage metrics only. The same limit applies to organizations that have Zero Data Retention enabled or that use customer-managed encryption keys, because contribution metrics are not available to them.